A park service planner wants to bring her chats from Claude for Government Web, the web app, into Claude Desktop on an agency laptop that has not been updated in a while and whose drive is nearly full. She asks what to sort out first.

Two checks on the computer come before the import. Claude Desktop must be version 4.29.0 or later, so she updates the app and restarts it, or asks her IT administrator to update it for her. The computer also needs enough free disk space, and the amount to plan for is 10 GB.

Her web app account must also use the same work email address as her account in Claude Desktop. With the update done and the space cleared, she opens **Settings**, goes to **Import & export**, and clicks **Import…**.